**My Python metric for Claude tool calls per message crashes with a division error on runs where no tool was used. What's a safe version?**

Guard the division with a check for an empty list. Here `messages` holds the Message objects that `client.messages.create` returned across your run, and `tool_call_messages` keeps those with a `tool_use` block:

```python
tool_call_messages = [
    msg for msg in messages if any(block.type == "tool_use" for block in msg.content)
]
total_tool_calls = sum(
    len([block for block in msg.content if block.type == "tool_use"])
    for msg in tool_call_messages
)
avg_tools_per_message = (
    total_tool_calls / len(tool_call_messages) if tool_call_messages else 0.0
)
print(f"Average tools per message: {avg_tools_per_message}")
```

When no tools were called, the list is empty and the average becomes `0.0` without dividing by zero. Otherwise, a value above 1.0 indicates that parallel tool calls are working.